**Describing every file of a skill served over MCP**

No file may be left out when a Model Context Protocol (MCP) server enumerates what a skill contains: `SKILL.md` and all supporting files MUST appear. Each one is described by its URI, its SHA-256 digest written as `sha256:` followed by hex digits, and its size in bytes. This supporting file (protocol revision `2026-07-28` or later) is 65 bytes long:

```json
{
  "uri": "skill://code-review/references/checklist.md",
  "digest": "sha256:dbab2de7bf7db9cc95cb6ce681c3690b26184db39f75b958a0287ca6d9e24e20",
  "size": 65
}
```

The Skills extension calls this list the manifest and carries it in a skill entry's `resources` field.